**Briefing: review, approval and accountability in Anthropic's AI-native SDLC**

*The problem.* Anthropic's AI-native SDLC playbook (August 21, 2026), a guide to rebuilding the software development lifecycle around AI agents, uses security to illustrate a bottleneck. Security teams are sized for human output. When agents multiply the amount of code produced, one of two things happens: the review queue grows, or code ships under-reviewed. The playbook holds that a regulated organization can accept neither outcome, so its security and policy checks must keep pace with the agents.

*The review model.* Traditionally, humans review every line of code at the Deploy stage, and governance takes place in review cycles, often inconsistently. The playbook replaces this with layers of agentic review and reserves human review for regulated and critical code. Governance is enforced while the AI acts, and hooks serve as the approval gates.

*The record.* Every stage closes by committing an artifact to version control, and the following stage opens by reading it. The artifacts include intent.md, spec.md, plan.md, the diff and its tests, the PR with its review findings, and the incident record. That chain of commits doubles as the audit trail, showing "who asked for what, what the agent produced, and who approved it."

*The human role.* People remain accountable for every decision that requires judgment. What changes is where their attention goes: it concentrates at the gates, where they review what the agent flagged instead of starting each stage from scratch. The playbook does not begin with full automation. Teams first prompt each step by hand, and the end state is a loop in which each accepted artifact fires the next gate.